**Annotated terminal session: two key replacements on Docker Compose**

An operator runs self-hosted Claude Managed Agents 0.17.0 on Docker Compose with an extra egress file. The server still uses the sample API key, and the encryption key was once rotated after a suspected leak.

```bash
unset ANTHROPIC_BASE_URL ANTHROPIC_API_KEY ANTHROPIC_AUTH_TOKEN
export COMPOSE_FILE=docker-compose.yml:docker-compose.egress.yml
```

Left set, those three variables would reach the server through Compose and be used for model calls. `COMPOSE_FILE` names every file, and would include `docker-compose.override.yml` if one existed. A custom project name would be exported as `COMPOSE_PROJECT_NAME`.

Before the upgrade, she stops clients and her own workers. She waits 2 minutes, the default, which is 1 minute beyond `CMA_SANDBOX_MAX_IDLE` in the running release's `.env`, so that sandboxes save their memory store files.

```bash
openssl rand -hex 32
```

The output becomes `CMA_SERVER__API_KEY` in both the old and the new `.env`. From the running release's Compose directory:

```bash
docker compose logs --no-color > incident.log
docker compose up -d
```

The logs come first because the restart erases them. Clients receive the key, and they and the workers start again.

The second replacement happens during the upgrade, right after the database backup. Rotating the encryption key wasn't enough, because the earlier key plus an old backup can still sign workers' tokens. She stays in the old Compose directory:

```bash
docker compose stop cma-server
echo "DELETE FROM store_config WHERE key = 'worker_token_key';" \
  | docker compose exec -T postgres sh -c 'psql -U "$POSTGRES_USER" -d "$POSTGRES_DB"'
```

On 0.15.0 or earlier, the service to stop is `cma-onprem`. Every server must be stopped before the delete, and the new release creates a fresh signing key when it starts. Had she already upgraded, she would stop running work, run these two commands in the running stack's directory, and start the new release again.